**Choosing a tool helper that needs no hand-written validation**

A developer who wants unbuffered tool input from the Claude API without writing schema checks has two options in the beta tool runner. Each compares the parsed input with the tool's schema and refuses to invoke `run` when it does not match, which covers the validation that `eager_input_streaming` shifts to the client. In TypeScript the choice is the Zod-based `betaZodTool`. In Python it is `@beta_tool`, provided the decorated function declares types for its parameters.